**I'm iterating on a plugin in a marketplace folder on my laptop. Do I have to bump the version every time I tweak a skill so Claude Code sees it?**

No, provided you added the marketplace from a local directory and the plugin's entry in `marketplace.json` uses a relative-path `source`, such as `"./plugins/my-first-plugin"`. With that setup, Claude Code reads the plugin's files directly from the directory, for example `my-marketplace/plugins/`.

Your edits take effect at the next session start. To pick them up without leaving the session you're in, run:

```
/reload-plugins
```

Neither route needs a change to the plugin's `version`. This applies to the local setup. If the marketplace is hosted in a git repository or at a URL, users who install from it get a copy in the plugin cache instead.